**What to check before asking Claude for a home screen widget**

Android 12 is the oldest system version, and 140 the oldest Android System WebView version, that will run a widget Claude builds for the home screen. The Claude app itself must be on its latest release. For the best result, the chat should use the newest Opus or Sonnet model. These conditions apply to custom widgets in Claude for Android, which Pro, Max, and Ultra plans offer in beta.